**`model_binding_mismatch` and `organization_binding_mismatch`**

These two `reason` values accompany `thinking_dropped` entries in `input_transformations`, the array that reports on preserved thinking blocks in Claude API responses (for example from `claude-opus-5-6`) under the beta header `thinking-binding-controls-2026-08-01`. `model_binding_mismatch` says that the current model can't read blocks from the model that produced this one; keep sending the whole conversation. `organization_binding_mismatch` says that another account produced the block, so the API dropped it. Neither is yours to fix. If an entry has a `type` or `reason` that your code doesn't recognize, ignore it.